An admin is troubleshooting network activity for one part of his organization's Claude Tag setup. Downloading every network event for the whole organization gives him far more rows than he needs.

The Claude Code 2.1.323 changelog announced a Scope filter for this job. It sits on the Network events tab of Claude Tag's Activity page, and it lets admins download one scope's events instead of the whole organization's. He opens the Activity page, goes to Network events, sets the Scope filter and downloads the result.

The same changelog lists another change for admins. Turning off Claude Tag for the organization now includes a confirmation step, with a dialog that says what stops. If he ever switches it off, he can read that dialog before confirming.